**Our platform team wants to hand everybody admin so that nothing breaks on Claude Models on Google Cloud (Anthropic managed). Is that really needed just to send requests?**

Sending requests doesn't take admin. Access on this platform is controlled through Google Cloud IAM, and an identity that makes API calls needs `roles/claude.user` on the project. That applies to developers and service accounts alike.

Keep `roles/claude.admin` for two cases. The first is organization-level routes, the paths that start with `/v1/organizations/`, which require it. The second is the Claude Console: of the predefined roles (`roles/claude.admin`, `roles/claude.user` and `roles/claude.viewer`), only admin can open it. Developers without Console access will have to ask someone who has it for the workspace ID, the value starting with `wrkspc_` listed under Settings > Workspaces.